**Checking whether a model can tune token spend**

To trade thoroughness for token efficiency on the Claude API, first confirm the model. Claude Haiku 5.5 qualifies, as do Claude Sonnet 4.6, 5, 5.5 and 5.6. The Opus versions are Claude Opus 4.5, 4.6, 4.7, 4.8, 5, 5.5 and 5.6. Claude Mythos Preview, Claude Mythos 5, 5.1 and 5.2 are covered, along with Claude Fable 5, 5.1 and 5.2. Each of these accepts the effort parameter, whether it is used through Managed Agents or the Messages API.